On disconnection, Claude Tag read-only mode covers the claude.ai route and leaves the Slack route open. While the mode is on, nobody can disconnect a Slack workspace or Enterprise Grid in claude.ai, an organization owner included. Uninstalling Claude's Slack app is still allowed, and that action can disconnect a workspace and delete the workspace's data. The Claude Tag API is a beta feature for Claude Enterprise organizations only.